**The four debugging phases of Superpowers**

The Superpowers plugin for Claude Code includes a systematic debugging methodology made of four phases. Its Claude marketplace listing gives them in this order:

1. Root cause investigation
2. Pattern analysis
3. Hypothesis testing
4. Implementation

The methodology carries a firm condition: root cause investigation is required before any fixes are made.